An automation engineer runs Claude Code from scripts and an SDK-based app on Vertex AI. Her list has three open items: a subagent setting she wanted in scripted runs, certificate-based Google authentication, and completing MCP sign-in through her app's custom URL scheme.

Claude Code 2.1.121 addressed each one. `CLAUDE_CODE_FORK_SUBAGENT=1` now works in non-interactive sessions, meaning the SDK and `claude -p`. On Vertex AI, the release added support for X.509 certificate-based Workload Identity Federation (mTLS ADC). In the SDK, `mcp_authenticate` now supports `redirectUri` for custom scheme completion and for claude.ai connectors.

After upgrading to 2.1.121 or later, she sets `CLAUDE_CODE_FORK_SUBAGENT=1` for her `claude -p` runs and supplies a `redirectUri` when calling `mcp_authenticate`.